The `PreToolUse` hook of the sample `code-quality` plugin (plugin-dev, anthropics/claude-plugins-official) is a prompt hook with the matcher `"Write|Edit"` and a timeout of 30. Its prompt tells Claude, before modifying code, to check formatting, naming conventions and documentation against the plugin's `code-standards` skill and to suggest improvements if the standards aren't met.

```json
{
  "matcher": "Write|Edit",
  "hooks": [
    {
      "type": "prompt",
      "prompt": "Before modifying code, verify it meets our coding standards from the code-standards skill. Check formatting, naming conventions, and documentation. If standards aren't met, suggest improvements.",
      "timeout": 30
    }
  ]
}
```